Every attempt to read a subsidiary's Claude configuration fails for a developer at a shipping container leasing firm, even though he copied the subsidiary's ID carefully. He has already retyped it twice and rotated his script's inputs.

His call is `GET /v1/compliance/organizations/{organization_id}/settings` in the Claude Compliance API, and its 404 `not_found_error` looks identical whether the ID is outside the key's organizations, is not a valid UUID, or the endpoint is not enabled for the parent organization. The way to narrow it down is elimination. He should call List organizations and confirm that the ID appears there. If it does not match, the ID is the problem. If an ID known to be good still produces the 404, the settings endpoint is not enabled for his parent organization, and the next step is to contact the firm's Anthropic representative.